**Q: Which Box connector tools does Claude have for finding things?**

The Box connector for Claude, which gives Claude access to enterprise content in Box, has three tools with "search" in their names. Two concern files, `search_files_keyword` and `search_files_metadata`, and one concerns folders, `search_folders_by_name`. Alongside these there is `list_folder_content_by_folder_id`, whose name refers to listing a folder's content by folder ID. Box administrators manage which of the connector's tools are available.